**Q: Nightly job, Claude drafts long documents, nobody watches it stream. Worth spending a week slimming the prompt to finish earlier?**

Probably not for speed. What matters in your case is the duration of the whole task, and in that kind of Claude API workload most of the time usually goes to writing output. A shorter prompt reduces time to first token (TTFT, the delay before the reply begins), because each uncached input token adds to it, but that delay is usually the smaller part of a long generation.

Slimming the prompt would mostly save cost. If a lower bill is a goal, the work can still be worth doing. Prompt trimming counts as a latency lever when the first-token wait is what matters, as in an interface where someone is waiting for text to appear.